Before a Monday pipeline meeting, the sales lead at a commercial cleaning firm wants one deal checked thoroughly, and he keeps forgetting which fields to look at. The crm-autopilot skill, part of Anthropic's Small Business plugin, keeps its field checks in a file named `cleanup-checklist.md`. Its made-up deal cleanup example applies every one of those checks to a single HubSpot deal, in seven numbered items:

1. Last activity date
2. Next-step field
3. Deal stage
4. Close date
5. Amount
6. Associated contacts
7. Notes hygiene

All seven appear in the review, including those that need nothing. In the example, items 1, 2, 4 and 6 carry proposals, the deal stage is flagged only, and the amount and notes hygiene get no action. The sales lead could therefore see what was checked as well as what might change.